A trucking company's maintenance agents keep one long thread per vehicle and carry a list of house rules. While tuning for Claude Fable 5.2, the developer prepares a cleanup: add a paragraph to the system prompt, reword the parts-lookup tool description, and delete outdated rules. The plan is to ship it to every thread overnight.

Roll it out to new conversations only. That applies to each kind of edit: adding system prompt text, changing a tool description, and removing lines from the system prompt or from the notes and rules that agents carry. On Claude Fable 5.2, resuming a stored conversation after `system`, `tools`, or an earlier message has changed can fail the prefix check, and a request that fails it gets a 400 error.

For an existing vehicle thread that needs new instructions, put them in the newest turn, or append a system message where mid-conversation system messages are available.